**We're building a chat UI on Claude Managed Agents, and when a tool call gets blocked I was going to print the reason string from the event right into the conversation. Good idea?**

Keep it out of the chat. The `reason_code` that appears in a tool-use event's `evaluation` object under the `auto` permission policy is not text to show end users. Values such as `high_risk` and `indeterminate` have two intended uses: your client code branches on them, and you keep them in audit records. For example, your handler can treat a denial with `high_risk`, where the server judged the call high-risk, differently from one with `indeterminate`, where the server reached no determination. You'll find the value at `evaluation.evaluated_permission.reason_code` on `ask` and `deny` outcomes.